**How much access does Anthropic actually get on my Cloud KMS key, and at what scope?**

For Claude customer-managed encryption keys (CMEK), Anthropic's service account gets two roles, both on the key itself: `roles/cloudkms.cryptoKeyEncrypterDecrypter` and `roles/cloudkms.viewer`. With gcloud, each role is its own binding. Run the command below, then run it again with `--role=roles/cloudkms.viewer`:

```bash
gcloud kms keys add-iam-policy-binding <your-key-name> \
  --project=<your-project-id> \
  --location=<region> \
  --keyring=<your-keyring-name> \
  --member="serviceAccount:anthropic-cmek-client-us@gcp-anthropic-cmek-clients.iam.gserviceaccount.com" \
  --role=roles/cloudkms.cryptoKeyEncrypterDecrypter
```

In the Google Cloud console, the roles appear as Cloud KMS CryptoKey Encrypter/Decrypter and Cloud KMS Viewer. Before saving, check that **Resource** in the **Grant access** dialog shows the key, not the key ring or project.